Emails asking staff not to install a certain Claude Code plugin haven't worked for Abdul, an IT manager. He would also like the company's formatter plugin to stay on for everyone.

Placed in managed settings, the `enabledPlugins` key becomes organization-wide policy:

```json
{
  "enabledPlugins": {
    "code-formatter@team-tools": true,
    "experimental-features@personal": false
  }
}
```

A plugin marked `false` in managed settings is blocked from installation at every scope, and it is hidden from the marketplace. A plugin enabled there can't be opted out of: even if a developer writes `false` for `code-formatter@team-tools` in `.claude/settings.local.json`, it stays on, because managed settings override local settings. Each key follows the `plugin-name@marketplace-name` pattern and takes a Boolean.